A game studio has a shell script that generates draft dialogue for side characters by sending plain HTTP requests to Claude through Google Cloud. Someone pasted a token into the script's config file. It worked at first and later stopped authenticating.

Raw HTTP calls to Claude Models on Google Cloud (Anthropic managed) carry an access token from Application Default Credentials, the mechanism through which Google credentials are found. These tokens are short-lived, so a stored copy goes stale. The fix is to delete the saved value and generate a token at the moment it's needed. On a machine with the gcloud CLI, this command prints one:

```bash
gcloud auth application-default print-access-token
```

The script should run the command before it makes its calls and send the output in the `Authorization: Bearer` header, with no `x-api-key` header.